**Pre-merge checklist: a hand-written Claude tool loop in Go**

Run through these items before merging a program that calls the Claude Messages API with tools through the Anthropic Go SDK and manages the conversation itself. The skeleton they refer to, where `addTool` is an `anthropic.ToolParam`:

```go
client := anthropic.NewClient()
tools := []anthropic.ToolUnionParam{{OfTool: &addTool}}
messages := []anthropic.MessageParam{
    anthropic.NewUserMessage(anthropic.NewTextBlock("What is 2 + 3?")),
}
for {
    resp, err := client.Messages.New(context.Background(), anthropic.MessageNewParams{
        Model:     "claude-opus-5-6",
        MaxTokens: 16000,
        Messages:  messages,
        Tools:     tools,
    })
    if err != nil {
        log.Fatal(err)
    }
    messages = append(messages, resp.ToParam())
    // print text, handle pause_turn, check for tool_use, build toolResults
    if len(toolResults) == 0 {
        break
    }
    messages = append(messages, anthropic.NewUserMessage(toolResults...))
}
```

- [ ] **Imports are minimal.** A loop of this shape needs `github.com/anthropics/anthropic-sdk-go/v2` and the standard library, nothing more.
- [ ] **Setup happens once.** The client, the tool list and the opening user message are created above the `for`. Each pass then sends `Model`, `MaxTokens`, `Messages` and `Tools`.
- [ ] **Tools are wrapped.** `Tools` is a slice of `anthropic.ToolUnionParam`, and a custom `ToolParam` enters it as a pointer in `OfTool`.
- [ ] **The reply is recorded first.** Nothing stands between the error check and `resp.ToParam()`. Resuming a pause and adding tool results both happen with Claude's reply already in the history.
- [ ] **A container ID is carried forward.** The skeleton does not show this. If any response has a container, every later request includes its ID, whether that request delivers tool results or re-sends after `pause_turn`.
- [ ] **No empty user turn can be sent.** A `tool_use` stop that holds no tool call is rare but possible, and the length check must come before the final `append`.